# Triage Log: Four Claude API Services Flagged for Poor Cache Hit Rates

A cost dashboard flagged four services whose prompt-cache reads were a small share of input. The engineer on rotation sorted them as follows.

**Document classifier.** Nearly all input is a different document each time. Unique per-request payload can never be cached, so nothing is broken and no fix exists. Closed.

**Nightly batch job.** The misses come from concurrent batch processing. They are artifacts, not a cache-breaker, and likewise have no fix. Closed.

**Research agent.** This one needed localizing. Its platform supports cache diagnostics, the first tool to try, so every request gained a `diagnostics` object: `previous_message_id: null` on the opening request, then the prior response's `id`. Each response's `diagnostics` object named where the two requests diverged, and no payloads had to be logged. On a platform lacking the feature, the fallback would have been diffing payloads. The engineer compared the divergence point with the three content-level suspects:

1. dynamic content above a cache breakpoint;
2. a context-editing pass, each of which breaks the cache;
3. a thinking block dropped by the API, which alters the messages cache from that block on.

The cause was the first: a timestamp above the breakpoint.

**Chat assistant.** It swaps models partway through conversations, and caches belong to one model. The swap, like any top-level `effort` change, now happens where the cache breaks regardless: between conversations or on the first request following a compaction, not the triggering one. A follow-up covers its short prompt, which may begin or cease caching because each model sets its own minimum cacheable prefix.